On her bus ride home, a nurse named Priya wants to look back at what she has been asking Claude about lately. She has only her Android phone and a Free plan account.

Claude's monthly recap, a summary of topics and usage patterns, can be opened from the mobile app. The steps are the same in Claude for iOS and Claude for Android:

1. Tap the menu button at the top left.
2. Tap your picture or initials at the bottom of the menu to open Settings.
3. Tap "Reflect."

Priya's Free plan qualifies, as do Pro, Max, and Ultra plans, while Team and Enterprise plans do not. Memory must be turned on for the recap to appear. Because the feature is rolling out gradually, she may need to check back later if it is missing.